An application security analyst runs automated scanners on every commit, and they pass. She still suspects that flaws in how the code behaves, as opposed to how it is written, are slipping through.

Anthropic's customer story on Qodo says this is where Qodo with Claude adds coverage: it detects complex security vulnerabilities that syntax analysis tools miss, and subtle behavioral issues that traditional static analysis tools miss. The story credits Claude's human-like understanding of code as essential for catching them. It gives one example from practice. After Qodo identified a critical security vulnerability, a Qodo customer noted, "This issue was very hard to catch for engineers after hours of investigating."